Bypassing cached content during a web fetch is the purpose of a parameter named `use_cache` in the Claude Messages API. Among the web fetch tool types that the API defines, the version described as having this parameter is the one numbered 20260309. Its object type is `WebFetchTool20260309`, a member of the `MessageCountTokensTool` union of tool types.